The build-view skill in the Deepline plugin, listed in the Claude marketplace, shares results or keeps a recurring report through a view. A view is a fixed URL on views.deepline.com that shows what a Deepline Play returns, and each run is kept as a version. Deepline's listing says to use it when results go to other people.